After a webinar, a training coordinator finds two files on the bot's server, one holding raw picture data and one holding raw sound. She needs a single video file to share with staff.

The recording bot in the Zoom plugin's Meeting SDK Linux guide (partner-built, in the anthropics/knowledge-work-plugins repository) writes `video.yuv` and `audio.pcm`, then merges them in post-processing with FFmpeg:

```
ffmpeg -video_size 1280x720 -pixel_format yuv420p -f rawvideo -i video.yuv -f s16le -ar 32000 -ac 1 -i audio.pcm -c:v libx264 -c:a aac -shortest output.mp4
```

The options placed before each `-i` describe that raw input. The video is read as 1280x720 frames in `yuv420p`, and the pattern subscribes at 720p. The audio is read as 16-bit little-endian PCM (`s16le`) at 32 kHz with one channel. The result, `output.mp4`, is encoded with libx264 for video and AAC for audio. In the guide's C++ code, the command runs through `system()`.